**Extensions in the MCP `initialize` handshake**

The `initialize` handshake carries extension negotiation on Model Context Protocol (MCP) version `2025-11-25` and earlier. The client uses `params.capabilities.extensions` in the request, and the server uses `result.capabilities.extensions` in the response. Identifiers and settings objects obey the same rules as on `2026-07-28` and later. A client request looks like this:

```json
{
  "jsonrpc": "2.0",
  "id": 1,
  "method": "initialize",
  "params": {
    "protocolVersion": "2025-11-25",
    "capabilities": {
      "elicitation": {},
      "extensions": {
        "io.modelcontextprotocol/ui": {
          "mimeTypes": ["text/html;profile=mcp-app"]
        }
      }
    },
    "clientInfo": {
      "name": "ExampleClient",
      "version": "1.0.0"
    }
  }
}
```

The server's `result` answers with `"capabilities": {"tools": {}, "extensions": {"io.modelcontextprotocol/ui": {}}}`.